# Body parameters of the beta `POST /v1/messages/count_tokens`

The request body of the Claude API's beta `POST /v1/messages/count_tokens` endpoint, which counts a Message's tokens without creating the Message, is built around two parameters that are not marked optional: `messages`, the input conversation, and `model`, the model for the prompt. The following parameters can be added optionally:

- `billing_policy`
- `cache_control`
- `compaction`
- `context_management`
- `mcp_servers`
- `output_config`
- `resumption`
- `speed`
- `system`
- `thinking`
- `tool_choice`
- `tools`